Aiko's client for a museum's audio-guide team already shows the list of exhibit scripts that a server offers. A curator clicks one and nothing appears, because the listing gave only names and addresses. Aiko needs the call that fetches the text.

That call is `resources/read` in the Model Context Protocol (MCP). The client sends it to the server to read one specific resource URI. The 2026-07-28 schema names the message `ReadResourceRequest`, a JSON-RPC request with four required members:

```ts
interface ReadResourceRequest {
  jsonrpc: "2.0";
  id: RequestId;
  method: "resources/read";
  params: ReadResourceRequestParams;
}
```

`jsonrpc` is always `"2.0"` and `method` is exactly `"resources/read"`. The message has an `id` because it is a request that expects a response. `params` cannot be left out; it is a `ReadResourceRequestParams` object, where Aiko puts the `uri` of the script the curator clicked.